`--log-level debug` on a Claude Code self-hosted runner (public beta, Team and Enterprise plans) shows whether Anthropic's control plane asked the runner to apply auto mode classifier rule lists. Each session produces a line containing either `the server asked this runner to apply` or `the server did not ask this runner to apply the auto mode lists it sends`. No runner setting triggers that request. Without it, sessions receive no list, whatever `--server-auto-mode-lists` says.

```bash
claude self-hosted-runner --log-level debug
```